**Q: Just got out of a sales meeting. I'm thinking a short recap today beats a polished one on Monday. Is that how the outreach-composer skill in Anthropic's Small Business plugin handles it?**

That's right. The skill holds that same-day timing matters more than polish, and that a short, accurate recap sent within hours beats a careful one sent Monday. Its post-meeting follow-up sequence is two messages over 10 days. The first goes out the same day and covers what was agreed, what happens next, and who does what, within 100 words. The second, on day +7, gives the specific next step if nothing has moved, within 50 words. If you promised a proposal, the sequence hands off to the plugin's `proposal-builder` skill rather than trying to cover it.